**Which rules are worth coding first in the flagging step of a Claude Tag policy audit? A couple of concrete examples would help.**

The goal of that step is to flag any setting or access that your organization's policy forbids, and two examples make good starting rules. One is a guest policy of `allow`, which you check in the `guest_policy` setting. The other is Claude being turned on (the `enabled` setting) in a channel that your organization hasn't approved. Run both against values read from the Claude Tag API (beta, Claude Enterprise organizations only) with `include_inherited` set to `true`, so inherited values count. For each finding, the entry in `sources` tells you which level the value comes from.